During code review, a tech lead notices that a teammate's Zoom client checks at startup that the server offers an exact number of functions and refuses to run if the total differs. He asks whether that check is safe.

The zoom-mcp skill in the Zoom plugin for Claude (anthropics/knowledge-work-plugins) is direct about it: "Do not hardcode tool counts in client logic." Tools are the operations that a server exposes over the Model Context Protocol (MCP), and tools on the Zoom MCP server can be added or removed. The skill says to treat the response to the protocol's `tools/list` request as the current source of truth for four things:

- tool names
- descriptions
- parameter schemas
- newly added or removed tools

The teammate deletes the fixed number and has the client read what is available from the `tools/list` response.